# Case study: one monorepo, six languages, one Bedrock model ID

A platform team maintains services in six languages and standardized them on `us.anthropic.claude-opus-4-6-v1`, the ID that routes Claude Opus 4.6 through the US regional (CRIS) endpoint of Amazon Bedrock's `bedrock-runtime` service. The ID was identical everywhere. Client construction in the Anthropic SDKs was what varied.

| Language | Import | Client |
|---|---|---|
| Python | `anthropic` | `AnthropicBedrock(aws_region="us-west-2")` |
| TypeScript | `@anthropic-ai/bedrock-sdk` | `new AnthropicBedrock({ awsRegion: "us-west-2" })` |
| Go | `github.com/anthropics/anthropic-sdk-go/bedrock` | `anthropic.NewClient(bedrock.WithLoadDefaultConfig(context.Background()))` |
| Java | `com.anthropic.bedrock.backends.BedrockBackend` | `AnthropicOkHttpClient.builder().backend(BedrockBackend.fromEnv()).build()` |
| PHP | `Anthropic\Bedrock` | `Bedrock\Client::fromEnvironment()` |

Python and TypeScript hand the ID to `client.messages.create` as `model`. Go and Java find credentials through the default AWS credential provider chain. PHP uses named arguments:

```php
$message = $client->messages->create(
    maxTokens: 256,
    messages: [['role' => 'user', 'content' => 'Hello, world']],
    model: 'us.anthropic.claude-opus-4-6-v1',
);
```

Rust needed one additional line. For models numbered 4.6 or lower, under a `global.` or a `us.` ID, its client must set the earlier API version as a default header. The team used `anthropic::platforms::bedrock` inside a Tokio async function:

```rust
let client = bedrock::ClientBuilder::from_env()
    .region("us-west-2")
    .default_header("anthropic-version", "bedrock-2023-05-31")
    .build()?;

let model = "us.anthropic.claude-opus-4-6-v1";
let question = MessageParam::user("Hello, world");
let params = MessageCreateParams::builder()
    .model(model)
    .max_tokens(256)
    .messages([question])
    .build();
let message = client.messages().create(params).await?;
```

The team also pinned its SDK versions at install time. The latest SDK defaults to API version `2026-10-21`, which models numbered 4.6 or lower don't support on Bedrock, so an unplanned upgrade could produce 400 errors. Each service sends its requests to `us-west-2`, a region that the `us.` prefix covers.